**Q: Is there a way to have a script answer Claude Code's "allow this tool?" prompts for me?**

Yes, with a hook on the `PermissionRequest` event. A hook is a handler, such as a shell command, that Claude Code runs automatically at a point in its lifecycle. `PermissionRequest` runs when Claude Code is about to ask you for permission to use a tool, and the hook can allow or deny on your behalf. It matches on tool name, using the same values as `PreToolUse`.

The hook decides by returning a `decision` object:

```json
{
  "hookSpecificOutput": {
    "hookEventName": "PermissionRequest",
    "decision": { "behavior": "allow" }
  }
}
```

Use `"deny"` to refuse. Exit code 2 isn't read as a decision on this event, and the hook can't approve what a deny rule refuses unless a mod overrides the rule.